**Pointing Windows devices at an SSH client under local app data**

An administrator whose Windows OpenSSH client sits under `%LOCALAPPDATA%\` can start the client path with that prefix in Claude Desktop on 3P, subject to three conditions. The SSH engine must be the device's OpenSSH program, selected by giving `sshTransport` the value `system-openssh`. The path must come from device management as a plain string. The option is also unavailable to Admin Console organizations. The key that carries such a path is `sshClientPath`, shown in the app as "SSH client program".